**Two data-analyst recipes for Claude Managed Agents**

"Build a data analyst agent with Claude Managed Agents" turns a CSV into a narrative HTML report with interactive charts, using a sandboxed environment and file mounting. "Build a Slack data analyst bot with Claude Managed Agents" produces a bot that, when mentioned with a CSV, replies in-thread with an analysis report and handles multi-turn follow-ups on the same session. Both are Claude Cookbook recipes dated April 2026.